**Two ways to write `--beta`**

`--beta` in the Claude Platform CLI names the beta features, meaning experimental Claude API features, that a command should enable. For more than one feature, the flag has two accepted forms. A single flag can hold the names separated by commas:

```
--beta feature1,feature2
```

The flag can also appear once for each name:

```
--beta feature1 --beta feature2
```

Both forms enable `feature1` and `feature2`, which are placeholders for real beta names.